**Q: Presumably claude-for-manufacturing fills in who confirmed the floor layout from my logged-in account?**

It does not. In the floor layout contract of Anthropic's claude-for-manufacturing plugin, the required `Confirmed by` header line holds the name or role the person typed, plus the date, and it is never taken from the account. The contract's rule is "No value, no save": without a typed name or role, the layout is not saved. A role is enough, as the worked example shows:

```
- **Confirmed by:** plant manager, 2026-11-10
```

If a stored layout lacks the line, every machine row is treated as `proposed`, the view draws outlines only, and it says the layout needs confirming.